"Which keys go at which level?" asks a developer configuring tracing for a Python tool that drafts comic-book dialogue with Claude. He wants prompts and replies recorded and sent through a pipeline of his choosing, all set in one place in code, and his first draft listed every setting side by side.

The `open_telemetry` argument of the Anthropic Python SDK client accepts a dict of OpenTelemetry settings. `tracer_provider`, the object that creates spans and passes them to an exporter, is a top-level key, as is `conversation_id`. `content_mode` sits one level down, under `traces`. The argument also accepts `False`, which turns spans off for that client:

```python
client = Anthropic(
    open_telemetry={"tracer_provider": provider, "traces": {"content_mode": "content"}}
)

quiet_client = Anthropic(open_telemetry=False)
```

Setting the argument overrides all `ANTHROPIC_OPEN_TELEMETRY*` environment variables. Any nested key he omits, such as `max_content_bytes`, uses its default of that option (0.75 MB in this case).